**Questions and answers: which rate limit does my Managed Agents call hit?**

Claude Managed Agents (beta) counts requests per minute (RPM) by endpoint group. These answers sort common calls into their groups.

**How fast can I create agents, sessions or vaults?**
Create operations on Agents, Sessions and Vaults are limited to 300 RPM. The scope is the organization, so all of your services draw on the same figure.

**What about retrieving, updating, listing or archiving them?**
Everything other than a create on those three resources falls into a second group with a limit of 600 RPM per organization. Neither the 300 group nor the 600 group has a listed maximum for concurrent requests.

**Do environments follow that create-versus-other split?**
No. Environments have a single group for all operations. It allows 60 RPM per organization and has a maximum of 5 concurrent, the only concurrency cap among the three groups.

**My workflow also uploads files and manages skills. Which group covers those calls?**
None of the three. The Files and Skills endpoints of the Claude API use the standard tier-based rate limits.

**Are these RPM figures carved out of my Messages API token limits?**
They are separate limits. Still, a session is not free of token limits: the model inference that happens inside it draws from your organization's standard ITPM and OTPM (input and output tokens per minute). A workload can sit well under 300 session creates per minute and still be held back by tokens.

| Call | Limit that applies |
|---|---|
| `sessions.create` | 300 RPM |
| `agents.retrieve` | 600 RPM |
| `environments.update` | 60 RPM, 5 concurrent |